From the first request with pruned screenshots onward, a computer use agent on a Claude model with preserved thinking carries invalid thinking blocks that someone must remove. If `thinking.type` is `"between_tools"` or `"disabled"` (on a model that accepts the value), the application does it, deleting all `thinking` and `redacted_thinking` blocks that follow the earliest pruned screenshot. With `thinking.type` set to `"adaptive"`, the Claude API can do it. That first request and all later ones then need the beta header `thinking-binding-controls-2026-08-01` and `thinking.block_binding.prefix_mismatch_behavior` set to `"drop_block"`.